**Q: Our organization uses customer-managed encryption keys, and I've seen two different "cmek" errors when downloading Artifact content. What's the difference?**

The Compliance API's Download Code Artifact Content endpoint (`GET /v1/compliance/apps/code/artifacts/{artifact_id}/content`) has two errors tied to customer-managed encryption keys, with different statuses and remedies.

A `400` whose `error.details.error_code` is `cmek_key_disabled` means that the organization's key can't be used, for example because it is disabled or revoked. Retry once the key can be used again.

A `422` with `cmek_org_unsupported` means that the organization uses customer-managed encryption keys and the export can't be served for it right now. Try again later, and contact Anthropic support if the error continues.